# Design note: BigQuery access for sessions behind the self-hosted Agent Proxy

**Context.** Claude Code sessions on self-hosted runners will run BigQuery jobs and queries through the self-hosted Agent Proxy (public beta), signing in with a Google Cloud service account key. The Claude Tag bundle, which lists the hosts these sessions may reach, can limit requests by method and path prefix.

**Rejected option: a path prefix as the only control.** A prefix such as `/bigquery/v2/projects/<project>/` looks like a project boundary, but it tests only the project in the URL. The tables and buckets that a job reads and writes are named in the request body, which path limits don't inspect. A job can read whatever table or bucket the service account can read. It can write wherever a dataset or bucket grants the account write access, even in another organization.

Method and path limits have general gaps too. Some hosts honor an `X-HTTP-Method-Override` header or a `_method` parameter, and some ignore letter case or `;` parameters. Such a host can accept a request that the bundle doesn't allow.

**Decision.** The main limits are set at the service, on the account's own permissions.

- Access is granted per dataset and per bucket. Write access goes only where sessions must write.
- VPC Service Controls restrict where data can go, covering exports and writes outside our projects. Read-only roles don't settle this, since BigQuery Data Viewer still allows exports.
- Where sessions need no jobs or queries, the account doesn't receive BigQuery Job User or any other role that can create jobs.

**Supporting controls.** The bundle allows only the paths that sessions need, and doesn't allow a prefix and then block part of it. Override headers are stripped for sessions that go through the self-hosted Agent Proxy.